**Q: `MerchantBackend` in anthropics/commerce-agents: which methods, and which can I skip?**

`MerchantBackend` is the interface that a deployment implements for the merchant agent. It is defined in `backend.py` of the `merchant_agent` package (`merchant-agent/core`). The interface has 8 reads and 5 `stage_*` methods, plus three methods for pending changes: `get_pending_changes`, `apply_change` and `discard_change`.

Three further methods are optional:

- `execute_analysis_query`
- `get_analysis_schema`
- `get_merchant_context`

The `stage_*`, apply and discard methods fit the repository's rule that every merchant write is staged until a person approves it. For listings with variants and for figures the platform cannot supply, `docs/backends.md` in the same repository gives the guidance.